Counting a rate-limited or timed-out case as a miss would lower an eval score for reasons unrelated to the Claude-powered app's content. The same goes for cases stopped by failed authentication or an environment setup error: the model never produced scorable output. Such cases stay out of the score's denominator while the harness is being repaired, and content edits are not aimed at them. When `/claude-api hillclimb` categorizes the failures of a stalled loop, they land in the harness/infra bucket.